**Writing the upgrade ticket for Claude Sonnet 5.6. We run with thinking off today. What thinking-related items belong on it?**

Put two items on the ticket.

1. **Thinking is always on.** Claude Sonnet 5.6 can't turn it off, and thinking can add cost and latency. Start at `low` effort, set through `output_config.effort`, to limit both.
2. **Longer progress updates are hidden by default.** Progress updates are the notes that Claude writes between tool calls. On Claude Sonnet 5.6, updates longer than a sentence or two come back as empty `thinking` blocks unless you set the display value to show them.

Also remove `"thinking": {"type": "between_tools"}` if your current requests send it, because Claude Sonnet 5.6 rejects that value with a 400 error.